A research engineer drafting a grant budget for a theorem-proving assistant wants a line item for Claude Mythos, though her lab doesn't have access yet. She estimates 10 million input and 2 million output tokens a month.

Mythos base prices match the Fable model with the same version number, given here per MTok (million tokens):

| Models | Input | Output | Her month |
| :-- | :-- | :-- | :-- |
| Claude Mythos 5.2, Claude Fable 5.2 | $8 | $40 | $160 |
| Claude Mythos 5.1, Claude Fable 5.1 | $10 | $50 | $200 |
| Claude Mythos 5, Claude Fable 5 | $10 | $50 | $200 |

All six have a 1M-token context window and 128K max output. The Mythos models have limited availability: only organizations verified through Anthropic's verification programs can use them, so her line item depends on that verification.